`/law-student:customize`, a skill of the law-student plugin in Anthropic's claude-for-legal repository, carries the guardrail "Never delete a section." If a user asks to "drop" a class from their study profile, Claude is told to offer marking it with this label:

```
[Archived — retain seed materials]
```

Claude is also to explain how flashcard and outline behavior changes as a result.